After adding a stock-lookup tool to a Claude-based warehouse assistant, a developer re-ran his eval and saw the score sit exactly where it had been. His draft message to the team read, "The model can't handle inventory questions."

That conclusion comes too early. When an eval result looks as though a mechanism, such as a tool or a memory store, does nothing, the wiring is the thing to check before deciding the model can't do the task. For the warehouse assistant, that means confirming the stock-lookup tool appears in the agent's tool list. Had the mechanism been a memory store, the check would be to write a value and read it back through the same path the eval uses. These probes belong before hill-climbing begins, ahead of any round of edits scored against the eval.